**Why an Admin API attach carries a second setting**

Naming the bucket is only part of an Admin API request that attaches customer-owned storage to a workspace. Enterprise Frontier Safeguards (EFS), a beta feature, needs your team rather than Anthropic to review Safety Cases, and an API attach alone doesn't switch Anthropic Human Review off. The Claude Console differs: saving the workspace there switches it off, a change that can take up to 2 hours. API callers therefore include `human_review` with type `disabled` inside `inference_data_privacy`, as in this Python argument:

```python
inference_data_privacy={
    "safeguards_storage": {
        "type": "external",
        "external_storage_id": "estrg_01SDCCSbTxrXDpWc1phhtcfK",
    },
    "human_review": {"type": "disabled"},
}
```